**Q: Claude Code refuses to start a cloud session even though I signed in with my claude.ai account. How do I work out what's wrong?**

Read the error on a recent version, because two releases made it more specific. Claude Code 2.1.296 (October 9, 2026) improved the errors for a refused cloud session to say why your organization's policy couldn't be loaded, and to name any API key or auth token that is overriding your claude.ai login.

Version 2.1.299 (October 14, 2026) covered another cause. When the refusal comes from a claude.ai login that was rejected or has expired, the error was changed to tell you to sign in again:

```bash
claude auth login
```